For a course project, Mei has to write a Linux program that joins a session and pulls the camera feed of the other person in it. She understands the individual calls but not the order from an empty `main` to a working subscription.

The complete navigation example in the Zoom plugin (anthropics/knowledge-work-plugins) for the Zoom Video SDK for Linux walks down the hierarchy one level at a time. Level 1 creates, initializes and joins; Level 2A gets the session; Level 3 gets the remote users; Level 4 takes a user's video pipe and subscribes:

```cpp
IZoomVideoSDK* sdk = CreateZoomVideoSDKObj();
sdk->initialize(init_params);
sdk->joinSession(session_context);

IZoomVideoSDKSession* session = sdk->getSessionInfo();
IVideoSDKVector<IZoomVideoSDKUser*>* remote = session->getRemoteUsers();

IZoomVideoSDKUser* remoteUser = remote->GetItem(0);
IZoomVideoSDKRawDataPipe* videoPipe = remoteUser->GetVideoPipe();
videoPipe->subscribe(ZoomVideoSDKResolution_720P, videoDelegate);
```

`GetItem(0)` picks the first remote user, and `videoDelegate` is Mei's object that receives the frames.